**My agent uses Claude's bash tool, and token usage is well above the few hundred tokens I expected for the tool. Where's the rest going?**

Those few hundred tokens pay for the tool definition alone. The bash tool lets Claude request shell commands, which your application runs and answers with a `tool_result` block, and what you send back consumes tokens too. There are three sources to look at:

- Command output, both stdout and stderr
- Error messages
- Large file contents

A verbose build log or a `cat` of a big file therefore uses tokens once you return it. Truncating long output in your application, for instance to its first 100 lines, reduces how much of that text goes back to Claude.